**Q: We struggle with messy utility bill uploads. How does Freedom Forever validate them with Claude?**

The solar installer deployed a file validation agent that processes about 1,500 documents, checking utility bills against internal system requirements. Anthropic's case study notes that these documents often include meter numbers and past usage data displayed in charts rather than text, which traditional OCR (optical character recognition) struggles with. Many uploads are photos of someone holding the document in their hand, and the case study says the agent handles these without issue. Rob Richardson, Freedom Forever's VP of Product, said the team found gaps in its validation rules. With web search enabled, he said, the agent filled in missing information for deeper validation and committed those learnings to a knowledge base for future runs.